A chief financial officer wants a letter to a late-paying distributor mailed this afternoon. He asks the company's counsel what harm one firm letter could do.

Counsel can point to the warning that the `/demand-draft` skill in Anthropic's litigation-legal plugin (claude-for-legal GitHub repository) attaches to its drafts. The send-gate note, a closing message for the reviewer that is stripped before the letter goes out, says of the demand letter: "Sending it may constitute an attorney communication, create FRE 408 (or state-equivalent) implications, and start the clock on disputes, counterclaims, and statutes."

These are three possible effects, stated as things that may happen. FRE 408 is the rule the skill associates with settlement-communication status. The same note says a licensed attorney reviews, edits and takes professional responsibility before sending, so that review comes ahead of the afternoon mail.